Tomás builds internal tools and uses fast mode when he works with Claude Code locally. Today his task runs in the browser at claude.ai/code, and he wants the same switch without moving the work back to his laptop.

In a Claude Code cloud session, a session running on cloud infrastructure, the `/fast` command toggles fast mode for that session. He types it into the message box:

```text
/fast
```

Two conditions have to hold. Fast mode must be available on his account, and the session's environment must have Claude Code v2.1.271 or later. The version requirement concerns the environment where the cloud session runs, so that is the version Tomás should check if the command does not behave as he expects. Because `/fast` is a toggle, the same command switches the mode off again.